**Same version number, different default**

Claude Opus 4.5 retains all prior thinking by default, yet Claude Sonnet 4.5 and Claude Haiku 4.5 hold thinking only for the turn in progress. The cutoffs differ by class. Full retention starts at Opus 4.5, Sonnet 4.6 and Haiku 5.5, and covers every Fable and Mythos model. Current-turn-only retention applies to Opus 4.1 and earlier, Sonnet 4.5 and earlier, and Haiku 4.5 and earlier. These defaults hold for Claude API requests that omit the beta context editing strategy `clear_thinking_20251015`.